HIPAA status for the browser use tool on Claude Platform is "Not eligible." The tool, which lets Claude read and interact with webpages in your application's browser, falls outside HIPAA readiness. The API doesn't enforce this by rejecting calls: requests that include the browser use tool are not blocked. A request containing `browser_toolset_20260801` can therefore complete normally while remaining uncovered.